One big Google Cloud Storage bucket holds logs for every department at a hotel chain, and the infrastructure lead proposes pointing the new housekeeping-schedule assistant at it "for now" and relocating later.

For Enterprise Frontier Safeguards (EFS, in beta) on Claude Models on Google Cloud (Anthropic managed), a shared, temporary bucket is the wrong fit. Customer-owned storage calls for a new bucket used by one Anthropic organization alone. If that organization already has a bucket, it can keep using that one.

Relocating later is also harder than it sounds. As soon as a workspace uses the bucket, the bucket is tied to the organization, and the tie should be treated as permanent. Its storage destination can no longer be deleted. A move to a different bucket starts with a request to the Anthropic account team.